# Questions to Settle Before Calling Beta Claude API Endpoints

**Can a response to a review case be taken back by reopening the case?**
No. Respond to Review Case, `POST /v1/compliance/review/cases/{case_id}/respond`, sends the caller's conclusion and closes the case. Once closed, a case can't be reopened.

**When does a request for a review item need an extra header?**
Get Review Item, `GET /v1/compliance/review/items/{item_id}`, fetches a message that Anthropic flagged for the organization to review, with its request and response included. If that message was recorded with a user profile, the profile's ID goes in the `anthropic-user-profile-id` header.

**Which endpoint describes the organization behind the key in use?**
Get Current Organization does. A request to `GET /v1/organizations/me` retrieves information about the organization that the authenticated API key is associated with.

**Will Retrieve API Key give back a key's secret?**
It never does. The Admin API endpoint `GET /v1/organizations/api_keys/{api_key_id}` is meant for managing keys programmatically, needs an Admin API key, and does not return the secret value. To view or create their own keys, users open API keys in the Claude Console.

**What do calls under `/v1/tunnels` need, and how stable are they?**
Those calls belong to the Tunnels API, and they must carry `anthropic-beta: mcp-tunnels-2026-06-22`. The API is in research preview, and it may change without a deprecation period.